**A serializer that always emits a list**

Reviewers at a chemistry-tutoring site read every message Anthropic had flagged and found ordinary homework questions. The developer's payload builder always includes a categories list, even an empty one, and he wondered whether he had to strip it out to report a clean result.

He doesn't. In the Safety Cases API (beta, part of the Compliance API), a clean finding for the whole Safety Case, the notice listing the flagged messages, is `determination="no_violation"`. `policy_categories` may be left out or sent as an empty list. In Python on Claude Platform, with a Console Admin API key in `ANTHROPIC_ADMIN_KEY`:

```python
client = anthropic.Anthropic(api_key=os.environ["ANTHROPIC_ADMIN_KEY"])

case = client.beta.compliance.review.cases.respond(
    "rvc_01Hq3Zt8KpWv5NcR2yLbXs7D",
    determination="no_violation",
    policy_categories=[],
)
```

The call closes the Safety Case permanently, so run it only after the review is finished.